A grocery delivery company has moved everyone to a new link between Claude and its order system, and removed the old connectors. The old pods, installed with Helm, still run in Kubernetes.

To stop an old install of an MCP tunnel marked "This is a beta tunnel" (Claude Enterprise), the engineer scales it to zero, waits for the gateway pods to go, and uninstalls:

```bash
kubectl -n mcp-tunnel scale deployment/mcp-tunnel --replicas=0
kubectl -n mcp-tunnel wait --for=delete pod --timeout=330s \
  -l app.kubernetes.io/instance=mcp-tunnel,app.kubernetes.io/component=gateway &&
  helm uninstall mcp-tunnel -n mcp-tunnel
```

The `&&` means the uninstall runs only if the wait succeeds. If the wait times out, she checks `kubectl -n mcp-tunnel get pods` for a stuck pod before running the commands again. She repeats this for each old install under its own name, `mcp-tunnel` by default. The name `mcp-tunnel-3` would act on the new install.